Graham runs operations at a company that has nothing to do with electronics. His staff use specialized in-house tools, and he wonders whether an AI lab would work with a business like his to improve its model. In a December 12, 2025 article, Anthropic says its partnership with Diode Computers, a circuit board company, can be replicated with any company in any domain or industry. The condition is that Claude is deployed in an agentic manner on tasks with clear success and failure criteria. Anthropic calls tasks that require deep subject matter expertise and domain-specific processes, tools and workflows great candidates for closer collaboration. Graham's first check is whether his tasks have clear criteria for success and failure. The article invited interested companies to fill out a form.